**Do we have to run a Kubernetes cluster to connect our internal MCP server to claude.ai, or will one Linux box do?**

A Linux host works. The MCP tunnel stack for Claude Enterprise has two setup paths: Helm for Kubernetes, and Docker Compose for a Linux host. Pick the one that matches where you will run the containers.

The stack is a few containers from Anthropic's published images that link your private Model Context Protocol (MCP) server to claude.ai. One deployment of it, in a cluster or on a host, is called an install, and a typical install includes `tunnel-client`, `mcp-proxy` and `setup`. On either path, an Owner (Owner or Primary Owner role) first creates the tunnel and its tokens under **Organization settings > Tunnels**.